**Q: Do I have to learn an Anthropic-specific syntax for declaring a tool's arguments?**

No. In a Claude API tool definition, `input_schema` is a JSON Schema object that defines the parameters the tool expects. This is the schema for a `get_weather` tool:

```json
"input_schema": {
  "type": "object",
  "properties": {
    "location": {
      "type": "string",
      "description": "The city and state, e.g. San Francisco, CA"
    },
    "unit": {
      "type": "string",
      "enum": ["celsius", "fahrenheit"],
      "description": "The unit of temperature, either 'celsius' or 'fahrenheit'"
    }
  },
  "required": ["location"]
}
```

Both properties are strings, and each has its own `description`. The `enum` keyword limits `unit` to two values. Because `required` lists only `location`, the `unit` parameter is optional.